**Decision guide: room settings, account settings or account profile**

Zoom's API has separate endpoints for a Zoom Room's settings, the Zoom Room account settings and the Zoom Room account profile. The partner-built Zoom plugin in Anthropic's knowledge-work-plugins repository assigns each its own granular OAuth scope in the reference file `granular-scopes.md`. A scope there names an action, such as `read` or `update`, then a resource, then a level. Three questions lead to the right string.

**Which resource is involved?**
- For Get or Update Zoom Room settings, found in the Zoom Rooms group, the resource is `room_settings`.
- For Get or Update Zoom Room account settings, found in the Zoom Rooms Account group, it is `account_settings`.
- For Get or Update Zoom Room account profile, in that same account group, it is `account_profile`.

**Is the call a get or an update?** The get endpoints use the `read` action: `zoom_rooms:read:room_settings`, `zoom_rooms:read:account_settings` and `zoom_rooms:read:account_profile`. The update endpoints use `update`: `zoom_rooms:update:room_settings`, `zoom_rooms:update:account_settings` and `zoom_rooms:update:account_profile`.

**Which level applies?** The plugin's reference lists all six of these endpoints twice, once with `:admin` and once with `:master`.

As an illustration, an integration that gets the account settings and the account profile, and then updates a room's settings, would look at these listed scopes at the master level:

```
zoom_rooms:read:account_settings:master
zoom_rooms:read:account_profile:master
zoom_rooms:update:room_settings:master
```

The admin-level equivalents replace the final `:master` with `:admin`, as in `zoom_rooms:update:room_settings:admin`.